A researcher's home directory is mounted on six lab machines. Claude Code tells him "Two Claude Code config files exist," naming `~/.claude/.config.json` and `~/.claude.json`, and he plans to move `.config.json` aside from the machine he is logged into.

When several hosts share a home directory, an update has to come before the move. Claude Code on every host must be at the version the message names or later. The relevant part of the message reads, for example:

```text
if several hosts share this home, first get every host to version 2.1.319 or later, since an older one can write a moved .config.json back.
```

One outdated machine among the six could put the file back. After updating all of them, he stops Claude Code processes on every host, moves the unwanted file aside, and starts none until no host lists it at its old path.